`tool.output` is an OpenTelemetry span event in Claude Code's telemetry. In version 2.1.283 (September 25, 2026), Claude Code added three kinds of output to it: the outputs of MCP tools, of WebFetch, and of WebSearch. These outputs are included when the environment variable `OTEL_LOG_TOOL_CONTENT` is set to `1`:

```bash
export OTEL_LOG_TOOL_CONTENT=1
```